Writers brainstorm with a screenplay assistant for dozens of turns, and the app returns Claude's earlier reasoning with each request. Occasionally one request reuses far less of the conversation than usual, though the tools and instructions never changed.

A dropped thinking block is one possible cause. Thinking blocks hold Claude's reasoning from previous assistant turns. When the Claude API drops one that isn't preserved on a given request, the prefix stored by prompt caching changes from that block's position onward on that request. The messages cache is invalidated, while the tools and system caches stay valid.

Blocks that the receiving model can read, passed back unchanged, keep the cache intact, so the app should return thinking blocks exactly as received. On models with preserved thinking, editing the tools, the system prompt or an earlier message can also get a 400 error when thinking blocks are sent back.